**Q: Gallery view works on phones in the Zoom Meeting SDK for Web, so I assume phone users can share their screen as well?**

They cannot. According to the `zoom-meeting-sdk-web` skill in the partner-built Zoom plugin (anthropics/knowledge-work-plugins repository), sending a screen share works on Chrome, Firefox, Edge and Safari 17+, but not on iOS or Android. For screen share failures on Safari, the skill adds that Client View, the SDK's full-page option, needs Safari 17+ with macOS 14+.

You are right about gallery view. The skill's browser support matrix lists it as working on all six platforms: Chrome, Firefox, Safari, Edge, iOS and Android. Safari is the entry with a condition there, since it needs version 17+ on macOS Sonoma.